**Two reasons an upload gets turned away**

Claude tries to upload a file in a browser session and the Anthropic SDK says no. One possible cause is where the path leads: with `/task/uploads` as the only upload root, a symlink there that points outside it is followed, and the upload is rejected because its destination isn't in an allowed directory. The other cause is that no policy was configured, in which case any upload identified by path or by document ID is rejected. Both trace back to one option of the beta browser toolset: `file_policy` in the Python SDK, `filePolicy` in the TypeScript SDK.